EFS (Enterprise Frontier Safeguards) is a beta feature that a platform company offering it to customers can also apply to its own people. Engineers, analysts and other staff use Claude in an internal organization, kept separate from the organization that carries customer traffic. That internal organization is eligible for EFS under the same EFS terms.